**Specific prompts and Claude usage limits**

Being specific and concise, and reviewing a prompt before sending it, are two practices that save messages against Claude usage limits. A specific message gives Claude clear, detailed instructions or questions and includes the relevant context, so that Claude understands the need better. It avoids vague queries, which may require clarification. The review step is a short check of the message for clarity and completeness, and it reduces the need for follow-up messages.